A software supplier has sent Devon, who handles contracts in procurement, a SaaS agreement with several new paragraphs about AI. He wants to know whether they match what his company will accept. The ai-governance-legal plugin, part of Anthropic's claude-for-legal repository, has a command for reviewing vendor AI terms:

```
/ai-governance-legal:vendor-ai-review
```

It checks the provisions against the team's own positions on three matters: training on data, liability, and model changes. Those positions live in the team's practice profile, the configuration file written by the plugin's setup interview, so the comparison is with what Devon's company has decided. As with every output of the plugin, the review is a draft for an attorney to check and is not a legal conclusion.